**Four mistakes to avoid when Keycloak authorizes self-hosted Claude Managed Agents**

A self-hosted Claude Managed Agents deployment signs workload authorization grants, and a Keycloak realm can accept them and issue tokens for one MCP server. In that realm, every agent has its own Keycloak user, and the deployment appears both as a **JWT Authorization Grant** identity provider and as a client. The following slips are easy to make.

**1. Reusing a session during realm tests.** An administrator changes a setting and retries a tool in the session that is already open. That isn't the test procedure. Any test call needs a session of its own, newly started, and a vault credential that covers all scopes.

**2. Leaving the test agent's user behind.** The test agent is added like any other agent, except that its user holds the role of every scope. Anyone able to start its sessions holds all of those scopes too. Delete the user each time testing ends.

**3. Doing part of a key replacement.** When the deployment has a new key set, replace the old one at once in both places that store it: the identity provider and the deployment's client. One more action follows. Open that client's **Settings** tab and click **Save**, since a key that was removed can otherwise go on working.

**4. Treating a disabled user as an instant cutoff.** To stop an agent, disable each user that the deployment's operator names. A token that Keycloak issued beforehand can still work for another 5 minutes. The exception is an MCP server that introspects the token every time.